**The per-minute limit across an organization's sessions**

The per-minute organization limit in Claude Managed Agents (beta) caps how much all of an organization's sessions do each minute. A thread that meets it, such as one working in a workflow run (the execution of an agent-written multi-agent program), stops. Its own stream gets a `session.error` whose message names a rate limit. Wait a minute before asking the agent to continue. With async tools the behavior differs: the server retries a tool call that meets this limit.